A volunteer coordinator for a hiking club in Los Angeles asked Deshawn, who writes the club's small automation scripts, to book a one-hour planning call at ten in the morning on March 15, 2025. The API Architecture guide in the Zoom plugin's rest-api skill gives him two ways to state that time in a Zoom REST API request body. He can send a local `start_time` without a Z and name the zone in a `timezone` field:

```json
{
  "topic": "Team Meeting",
  "type": 2,
  "start_time": "2025-03-15T10:00:00",
  "timezone": "America/Los_Angeles",
  "duration": 60
}
```

Or he can send UTC directly, marked by the Z suffix, with no `timezone` field:

```json
{
  "topic": "Team Meeting",
  "type": 2,
  "start_time": "2025-03-15T17:00:00Z",
  "duration": 60
}
```

Both bodies carry the same `topic`, `type` and `duration` fields; only the way the start time is written differs.